**Q: A reviewer on anthropic-sdk-go marked my `append` call as Important. All I did was add one item to the function's variadic parameter. What's the harm?**

Calling `append` on a variadic parameter can write into the caller's slice, which means that your function may change data belonging to the code that called it. For that reason the review rules in `REVIEW.md`, which govern hand-written code in the Anthropic SDK for Go, list it among the issues to report as Important, alongside functional bugs. The rules name two fixes: use `slices.Concat`, or use a new slice.